**Analytics API (Claude for Government)**

The Analytics API is a read-only HTTP API in Claude for Government, currently in beta. It reports how many tokens an organization used and what that usage is estimated to cost, and it can break the figures down by day, hour, member, product, or model. Its numbers come from the same metering that feeds the Analytics page. The intended users are organization owners and the teams who want usage and estimated cost inside their own tools.